The sprint plan at a ski resort's software team reads: "point the snow-report agent at our servers, run the ready-made helper program, done." The resort uses Claude Models on Google Cloud (Anthropic managed), and until now the agent's commands ran in Anthropic-managed containers.

The helper in question is the worker. A self-hosted sandbox in Claude Managed Agents (beta) depends on this program, which carries out the agent's bash and file tool calls on your machines and sends each result back. A cloud environment has no worker for you to operate, so it is a new component after the switch.

On Claude Models on Google Cloud (Anthropic managed), running a prebuilt worker is not the route. The team writes its own, and that worker authenticates with the platform's credentials instead of an environment key. The plan needs development time for it.